# Worked example: reading two failed deletes in the Claude Compliance API

A cleanup script sends two requests, one for a text project document (an ID starting `claude_proj_doc_`) and one for an unrelated project. Each returns 404 with the type `not_found_error`.

**The document.**

```text
DELETE /v1/compliance/apps/projects/documents/{document_id}

No project document found with the provided id, or it has already been deleted.
```

The document ID does not exist or the document is already gone. A read of its content or metadata would have reported the same condition as `No project document found with the provided id.` These messages apply to text documents and not to project files. To confirm, the engineer calls `GET /v1/compliance/apps/projects/{project_id}/attachments` for the document's project. The call succeeds and the document is absent from the current attachments, which means it was deleted.

**The project.**

```text
DELETE /v1/compliance/apps/projects/{project_id}

No project found with provided id, or it has already been deleted.
```

The engineer tries listing this project's attachments as well, and that call fails with `No project is found with the provided id.` The wording differs because the detail, attachments, and collaborators endpoints use one message and the delete endpoint uses another, but both are returned when the project ID does not exist or has been deleted.

The check that helps here is the Activity Feed, the Compliance API's record of events, which keeps a project's lifecycle events available after the project itself disappears. Searching recent `claude_project_created` and `claude_project_deleted` activities for the ID, the engineer finds one of each. The project was real and had been deleted before the script ran, which accounts for both responses.